**Settings that stay with the profile after a device moves to the console**

Even on the Enterprise Admin Console's configuration, a Claude Desktop device reads four things from its managed profile. Network proxy keys come from the profile, as does `disableWslSessions`. So do the keys that keep a device on its managed profile. A `false` value for `isLocalDevMcpEnabled` also carries through, but it affects only local (stdio) servers among the console's managed MCP servers. This list describes profiles that set at least one key beyond the app-behavior keys, and `forceLoginOrgUUID` is one such key.